**Q: I'm new to Anthropic's knowledge-work-plugins repo and found something called data-visualization. What is it, and where does it fit?**

**A:** It is a skill in the Data Analyst plugin, named `data`, in Anthropic's GitHub repository anthropics/knowledge-work-plugins. The skill file lives at `data/skills/data-visualization/SKILL.md`. It covers four areas: guidance on selecting a chart, Python code patterns for visualization, design principles, and accessibility considerations. The Python libraries it names are matplotlib, seaborn and plotly. The plugin that contains it is designed primarily for Cowork, Anthropic's agentic desktop application, though it also works in Claude Code.